**My parser crashed on a Compliance API Activity Feed entry with `organization_id: null`. Isn't every event tied to an org?**

No, so make that field nullable. On an Activity object, `organization_id` normally names the organization where the activity occurred, but it is `null` when the event isn't tied to any organization. Activities that belong to a member's account rather than to one organization are an example.

There is a third case. Some activities recorded for a parent organization are also copied to its linked organizations, and on such a copy `organization_id` holds the organization that received the copy.

`organization_uuid` follows exactly the same scoping rules but expresses the value as a UUID, so it can be null as well.